How should work be divided among several Pigment applications? That decision, together with the design of Hub-and-spoke data flows and the planning of Test & Deploy across environments, is handled by a single skill in the Pigment plugin for Claude. It is labelled a planning skill and is called `architecting-multi-application-solutions`.